"How do I get my admin login out of the CLI and into my script?" asks a developer on a birdwatching field-guide app. He signed in to his Claude Console organization with `ant auth login --profile admin --admin`, which stores the credential under an `ant` CLI profile named `admin`. His script uses the Claude SDK.

The command `ant auth print-credentials --profile admin --access-token` outputs that profile's access token. Wrapping it in command substitution puts the value in the variable that the SDK and the CLI read:

```bash
export ANTHROPIC_AUTH_TOKEN=$(ant auth print-credentials \
  --profile admin --access-token)
```

This `org:admin` token is short-lived, and the variable is never refreshed on its own. Running the same line again fetches a new token when the old one has expired. `ANTHROPIC_API_KEY` must be unset in that shell, because otherwise the key is used in place of the token.